Nothing runs at all for a veterinary clinic's appointment agent: the request to start a session comes back as a 400 whose message names two hosts. Those hosts belong to the calendar and reminder tool servers that the agent declares. In Claude Managed Agents, an environment with `limited` networking denies outbound access by default, and session creation fails with a 400 naming the blocked hosts when the agent's MCP servers are not allowed. Two fixes exist. The developer can set `allow_mcp_servers: true`, which defaults to `false` and permits the agent's configured MCP endpoints, or can add each MCP server domain to `allowed_hosts`:

```json
{
  "networking": {
    "type": "limited",
    "allowed_hosts": ["calendar.example.com", "reminders.example.com"]
  }
}
```

On the second route every declared server needs a matching entry, and a bare hostname matches only that exact host.